Naming JSON keys in the prompt is one way to specify an output format for Claude. Each key is listed with its permitted values or its type in parentheses:

```text
Analyze this feedback and output in JSON format with keys: "sentiment" (positive/negative/neutral), "key_issues" (list), and "action_items" (list of dicts with "team" and "task").
```

Here `sentiment` is limited to three values, `key_issues` is a list, and every entry in `action_items` carries a `team` and a `task`. Structured outputs on Claude Platform is preferred over this pattern for JSON that must follow a schema, unless a schema is not flexible enough.